A client that already parses the `Resource` objects of `resources/list` can reuse that handling for skill directory listings in the Model Context Protocol (MCP). A listing of `skill://pdf-processing/templates`, shortened here to one child, looks like this:

```json
{
  "jsonrpc": "2.0",
  "id": 7,
  "result": {
    "resultType": "complete",
    "resources": [
      {
        "uri": "skill://pdf-processing/templates/invoice.md",
        "name": "invoice.md",
        "mimeType": "text/markdown"
      }
    ]
  }
}
```

Under SEP-2640, the Final Skills Extension proposal created 2026-04-23, the request that produces it sends `"params":{"uri":"skill://pdf-processing/templates"}` to a server declaring `directoryRead: true`, with the method `resources/directory/read`.